**Comparison: isolated environments and sandboxes on Railway**

Railway, a cloud provider for developers, offers two features that it describes as isolated. They are meant for different jobs.

| | Isolated environments | Sandboxes |
|---|---|---|
| What Railway provides | An environment for previewing a change | A short-lived Linux VM (virtual machine) |
| Uses that Railway names | Pull requests, staging, experiments | Agents, builds, untrusted code |
| Detail that Railway highlights | Each has its own variables | Can be created in seconds, Railway says |

An isolated environment lets a developer see a change separately from production. A team reviewing a pull request, maintaining a staging setup or trying an experiment can spin one up, and each environment carries variables of its own. Railway summarizes the feature as "Preview every change".

A sandbox is an isolated place to execute work for a short time. An agent that needs a Linux machine, a build, or a piece of code that the developer does not trust each matches a use that Railway lists for sandboxes. These VMs are short-lived, and Railway's claim is that creating one takes seconds.

Both features belong to a platform that also hosts the rest of an application. Under the heading "Run the full stack", Railway lists Postgres, MySQL, Redis, MongoDB, volumes and S3-compatible buckets, which are placed beside a developer's services on private networking.